The error code `cmek_key_unreachable` arrives with a 503 status from the Messages API on Claude Platform. It signals that the key management service holding the workspace's customer-managed key (CMEK) can't be reached. A CMEK is the key you keep in your own service and that Anthropic uses to encrypt the workspace's data. You can retry requests that fail with this code. Failures may begin up to an hour after the service becomes unreachable, and the underlying fix is restoring access to that service.